**Q: Am I right that playing a raw Zoom PCM recording and converting it to WAV use the same format flags?**

Yes. In the zoom-meeting-sdk-windows skill, from the partner-built Zoom plugin in anthropics/knowledge-work-plugins, both commands for audio captured with the Zoom Meeting SDK for Windows describe the file as `-f s16le -ar 32000 -ac 1`. That means signed 16-bit little-endian PCM, sampled at 32kHz, in mono.

To play the file:

```cmd
ffplay -f s16le -ar 32000 -ac 1 audio.pcm
```

To convert it to WAV:

```cmd
ffmpeg -f s16le -ar 32000 -ac 1 -i audio.pcm output.wav
```

The conversion uses ffmpeg instead of ffplay, introduces the input with `-i`, and ends with the output name `output.wav`.